**Sharing skills across repositories with their own versions**

Shared skills sometimes outgrow a single repository's root `.claude/skills/` folder: they have to serve several repositories, or they require independent version history. Claude Code's answer for either need is to package them as a plugin. That gives a platform team a single location for versioning and updates. Name clashes with skills defined in individual directories cannot occur, because each packaged skill is addressed as `plugin-name:skill-name`.